Letting employees reach and analyze data without technical expertise, and without building a custom dashboard for every inquiry, was a key challenge for L'Oréal as it took up generative AI. The cosmetics company started that work in 2023, with years of developing and deploying traditional AI applications behind it. Its broader need, as the Claude case study on L'Oréal describes it, was to democratize AI for a global workforce while keeping security, governance and business value intact.